**Q: We want to put "Endorsed by Anthropic" on our landing page now that our app is in one of their directories. Any problem?**

There is, unless Anthropic has approved it in writing beforehand. Under the Anthropic Software Directory Terms, anyone who submits an app, MCP server, Skill folder, plugin, or other software to an Anthropic directory agrees not to make any statement regarding the Anthropic Services that suggests partnership with, sponsorship by, or endorsement by Anthropic without Anthropic's prior written approval. "Endorsed by Anthropic" is exactly that kind of statement, and wording that merely suggests sponsorship or partnership is covered too. Separately, you must comply with Anthropic's Trademark Guidelines at all times.